Automatic prompt caching in the Claude Messages API targets the last cacheable block, so its result depends on whether the last block already carries an explicit `cache_control`. If the block's marker has the same TTL (cache lifetime) as the top-level `cache_control` field, automatic caching is a no-op and adds nothing. If the TTLs differ, the API returns a 400 error.